**How do I work out whose signatures today's Access Transparency checkpoint needs? Rotation day especially confuses me.**

Start from Anthropic's Published key fingerprints table and collect every key that it lists as signing on the date you fetch the checkpoint, regardless of what the API's key set contains. Then remove two kinds of key: any whose algorithm you do not support, and, before February 12, 2027, the ML-DSA-65 key. What remains is the required set, and a newly fetched checkpoint of the transparency log (beta) needs a valid signature from each key in it.

On the switch date of a planned rotation, you require one of the two ECDSA keys, old or new: the one that the checkpoint names.